**Which Claude plugin has `find_tickets` and `unified_search`**

Two tool names, `unified_search` and `find_tickets`, appear together on one plugin page in the Claude marketplace on claude.com. They make up the full tool list shown for a plugin meant for searching events and viewing tickets. That plugin is Ticketmaster, whose app is described there as helping people discover upcoming concerts, sports games and theatrical productions.